# Troubleshooting: Claude spend numbers look wrong (Team and Enterprise plans)

**No spend reports appear under "How much is Claude costing?"**
This section of the Analytics Overview page normally shows usage limits, spend concentration, total spend (a graph of actual spend and list price) and spend by model. On a seat-based Enterprise plan, spend reports appear only when the organization has enabled usage credits.

**Spend seems far too low for how much people use Claude.**
On a seat-based Enterprise plan with usage credits enabled, both the dashboard and the exported CSV spend report cover overage only. Usage inside the seat allotments isn't included. A usage-based Enterprise plan is different, because its export captures the organization's full usage.

**Today's activity is missing.**
Spend data is refreshed daily and carries a one-day delay. Check again tomorrow.

**Claude Code spend dropped compared with an older report.**
Look for new line items before concluding that usage fell. Part of the activity formerly grouped under Claude Code, including Code Review and security features, is now listed separately.

**The figures differ from the invoice.**
Find out where the figure came from. Analytics chat, the Analytics API and spend reports exported from the analytics dashboard should closely match the invoice. Spend grouped by project tag may not match it. When working from the cost and usage endpoints of the Analytics API export, check which price was read, since those endpoints include both the discounted price and the list price.